The review-issue command in anthropics/claude-cookbooks lists five guidelines for GitHub issues classified as Questions, those asking about usage, API behavior or clarification. Claude is told to provide helpful, direct answers when possible and to link to relevant documentation at https://docs.claude.com. It references specific cookbook examples if applicable and suggests Discord, at https://anthropic.com/discord, for ongoing discussion. If the matter is an API bug, Claude directs the person to report it at the appropriate channel.